**Retrying refused batch requests on Claude Platform**

Retrying refused batch requests is a two-batch pattern on Claude Platform. A batch is a group of requests submitted together, and some of them may be refused. The first step is to look through the batch's results and find the refused requests. The second step is to send those requests to another model in a second batch.